`GET /api/v2/pages/{id}` returns a single Confluence Cloud page. The confluence-api skill in Anthropic's claude-tag-plugins repository lists its parameters: `version`, a number that fetches a historical version of the page; `get-draft`, a boolean; `body-format`; and a family of include flags. Those flags include `include-labels`, `include-properties`, `include-operations`, `include-likes` and `include-versions`.

```
GET /api/v2/pages/{id}?version=3
```